**Q: I see `requires_action` as the stop reason on an idle Claude Managed Agents session. Is something broken, and how do I get it moving from my terminal?**

A `session.status_idle` event with `stop_reason.type: requires_action` tells you that the session is waiting on you. One example is a tool call paused for approval. You can answer such a call by attaching your terminal with the `ant` CLI:

```sh
ant beta:sessions connect "$SID"
```

While a call awaits approval, the input line becomes **Allow tool call?** with the choices **Yes**, **No**, and **No, and tell the agent why**. The CLI sends your decision as a `user.tool_confirmation` event, and a typed reason goes in `deny_message`. Ctrl+C detaches while the session keeps running. The command needs an interactive terminal unless you add `--web`.